**We blocked the Claude mobile apps this morning, yet someone just got a push notification showing a bit of Claude's reply. Did the block fail?**

Not necessarily. That's a current limitation of the Mobile app restriction setting on Team and Enterprise plans. Push notifications may keep arriving, including short previews of Claude's responses and iOS Live Activities.

Voice features have gaps too. A voice call that was already open carries on until it ends, for up to about an hour. In Claude Duet's mobile apps, dictation, read aloud, and new voice calls may still function. In Claude for iOS and Claude for Android, dictation and read aloud may occasionally work.